**Q: What's Claude Tag? Saw it listed with the Claude Code integrations. Is it tied to my personal account?**

Claude Tag works through a shared identity. It runs `@Claude` as your organization's identity, and the access that `@Claude` has is configured by an admin.

The reason to use it is shared team access: the team works with one `@Claude` whose access an administrator has set up. Among the Claude Code integrations, it's the one aimed at that need. Check your plan before you count on it, because Claude Tag is for Team and Enterprise plans.